apt, dnf, and apk are package managers that can install the Claude Code CLI. They are available as install options on Debian, Fedora, RHEL, and Alpine. These options sit alongside the other install methods for the Claude Code terminal CLI: the native install, which is the recommended one, Homebrew, and WinGet.